**Commit history: moving a kiosk app to Anthropic's official C# SDK**

**Commit 1: Update the `Anthropic` package reference**

The project was pinned to a 3.X release of the NuGet package `Anthropic`, which was the community-built tryAGI SDK. The same package name at version 10 and later is the official Anthropic SDK for C#. Staying on the former client would have meant referencing `tryAGI.Anthropic`, its new home. We chose the official SDK.

**Commit 2: Rewrite the greeting call**

The request to the Claude API is now a `MessageCreateParams` with a token limit, one user message and a model. `Messages.Create` is the non-streaming call, so it waits for the full response.

```csharp
using System;
using Anthropic;
using Anthropic.Models.Messages;

AnthropicClient client = new();

MessageCreateParams parameters = new()
{
    MaxTokens = 1024,
    Messages = [new UserMessageParam { Content = "Hello, Claude" }],
    Model = Model.ClaudeOpus5_6,
};

var message = await client.Messages.Create(parameters);
```

**Commit 3: Stream the reply**

The kiosk should react while output is still arriving. `Messages.CreateStreaming` takes the existing `parameters` and returns an `IAsyncEnumerable`, which lets the app process every chunk individually. This loop replaces the last line of commit 2:

```csharp
await foreach (var message in client.Messages.CreateStreaming(parameters))
{
    Console.WriteLine(message);
}
```

**Commit 4: Add a naming note for maintainers**

To find streaming calls in this codebase, search for SDK method names ending in `Streaming`. The Anthropic C# SDK puts that suffix on every streaming method, including any that lack a non-streaming variant. The chunk streams generally map to server-sent events (SSE) or JSONL responses.